**First call closed cleanly, then the stream failed**

Picture a streamed Claude API response with two strict tool calls (`strict: true`). The first block closes normally, and the stream then ends on `max_tokens` during the second. Neither call should be executed. After an `error` event or any stop reason besides `tool_use`, even finished-looking blocks are off limits. The event that closed the first block, `content_block_stop`, is not evidence that its call is safe to run.